**Q: Earliest point MCP can actually delete Roots, Sampling and Logging from the spec?**

Removal becomes permitted in specification versions released more than one year after the release of the version that deprecates them. SEP-2577 (created 2026-04-14), the Model Context Protocol proposal behind the deprecation, says such versions MAY remove Roots, Sampling and Logging entirely. The keyword is MAY, so removal at that point is allowed and not required, and the proposal names no fixed removal date. It planned the deprecating release for June 2026. Any version released inside the first year MUST still include the three features as deprecated.